**I hooked Spotify up to Claude last week. Do I have to type "use Spotify" every time I want it involved?**

No, you don't need to name it each time. A connected app is an outside service, such as Spotify or Instacart, that you have linked to Claude so that Claude can access it on your behalf. Once the link is in place, Claude can bring that app up by itself when it fits what you are doing in the conversation. Claude looks at what you're asking about, and if Spotify matches that context, the suggestion appears in the thread. Connected apps work on Claude, Claude Desktop, and Claude for iOS/Android.